"It did exactly what I said it would," a developer says of his edit to a Claude-powered concert-ticketing agent. He predicted fewer tool calls, and the count fell. Cost per task, though, came out level with the version already running.

Under the adoption gates of an eval-driven cost-reduction search, this candidate is rejected. Showing the predicted mechanism satisfies only one of three gates registered before round 1. The cost-margin gate asks for a configuration strictly cheaper than the incumbent (the current setup) beyond a registered margin, measured at the stated pricing basis. A cost tie with the right mechanism is classed as an edit that didn't bite. Staying inside the quality band on held-out cases does not rescue it, because adoption needs all three gates. The ticketing agent keeps its existing prompt.